**After migrating from Claude Opus 5 to Claude Fable 5.1, which turns can actually fail the preserved-thinking prefix check?**

Only the turns that Claude Fable 5.1 produces after the migration. The prefix check is the Claude API's test that the conversation before a replayed `thinking` block is unchanged, and it needs a conversation record to compare against. A block from an older model such as Claude Opus 5 carries no such record for Claude Fable 5.1 to compare. Suppose turns 1 to 10 came from Claude Opus 5 and you once reworded turn 3: the Claude Opus 5 blocks that follow that edit stay valid. From the first Claude Fable 5.1 turn onward, though, its new blocks are checked, and editing the history before them can break the check.